Before the holiday rush, a hotel group wants to rehearse an upgrade of its concierge agent. An engineer restores last night's database into a second cluster and copies the production configuration over, storage settings included, so that the rehearsal sees the same restaurant menus and city maps.

Sharing the storage is the dangerous part. On self-hosted Claude Managed Agents, the Files API (preview) keeps file contents in a file store, and only one deployment should have access to a given store. A server that runs on a copy of your database, such as a staging or rehearsal server, can delete your files.

The engineer should take the production store out of the copied settings and make sure that the second cluster has no access to it. If the rehearsal needs files, it gets a store of its own.